**Q: I assumed the Claude API would just skip schema features it doesn't handle, but my structured outputs request came back with a 400. The schema is copied out of our OpenAPI spec. What should I clean up?**

Unsupported JSON Schema features aren't skipped. With structured outputs, where Claude's response follows the schema you send in `output_config.format`, those features return a 400 error, so take them out before sending.

A schema from OpenAPI has a second thing to check. Keywords that aren't part of JSON Schema should be removed as well, and OpenAPI's `nullable` is one example. So the cleanup has two removal passes: unsupported JSON Schema features, then foreign keywords. While you're editing, make sure every object sets `additionalProperties` to `false`.